**Q: Am I right that the process-letter skill's management meeting invite tells buyers not to record the session? And what's the usual running order?**

A: You are right. "No recording" is one of the ground rules that the process-letter skill lists for a management meeting invitation, together with confidentiality and a format for questions. For the running order, the skill gives the typical management presentation agenda as overview, financials, operations, growth and Q&A. Agenda and ground rules are two of the invitation's six parts. The skill drafts letters for sell-side M&A processes and is part of the Investment Banking plugin in Anthropic's GitHub repository anthropics/financial-services.